# How to harden a schema validator for MCP tools

These steps apply to a Model Context Protocol (MCP) implementation that validates tool schemas written in JSON Schema 2020-12, as permitted by SEP-2106, a Final proposal created on 2026-01-06. They assume that a tool definition may be malicious.

1. **Decide whether to offer remote fetching at all.** A `$ref` is a reference from one schema to another, and a non-local one points outside the current document. A mode that fetches such references is optional under the proposal. If it exists, it is opt-in and MUST be off by default.

2. **Restrict where that mode can connect.** It SHOULD enforce an allowlist of hosts. The minimum alternative is to reject loopback, link-local and private network addresses.

3. **Constrain and record each fetch.** The mode SHOULD apply timeouts and size limits, and it SHOULD write the dereferenced URIs to a log.

4. **Reject what cannot be resolved.** With fetching off, a schema that depends on an external `$ref` may fail to validate. Such a schema SHOULD be rejected. Silently treating it as permissive is the behavior to avoid.

5. **Bound the validator's work.** Schemas can be built from `anyOf`, `oneOf`, `allOf`, `if`/`then`/`else` and `$defs`, and pathological mixes of them are expensive to evaluate. Implementations SHOULD apply reasonable limits to prevent CPU denial of service. A depth limit on schemas, a ceiling on the total subschema count, or a per-validation time budget are the examples the proposal gives, and it sets no specific numbers for them.

SEP-2106 is a historical record of the accepted design, so confirm these rules against the current MCP specification.